**Q: I installed the Telegram plugin and saved my token, so I assumed messages would just start flowing into Claude Code. Did I miss something?**

Installing and configuring aren't enough. For the Telegram channel (a research preview plugin that pushes messages into a running Claude Code session), two more steps let messages to your bot reach the session. First, exit Claude Code and restart with the channel flag:

```bash
claude --channels plugin:telegram@claude-plugins-official
```

Then reconnect the plugin's MCP server at the Claude Code prompt, which starts it with your token:

```
/mcp reconnect plugin:telegram:telegram
```

The message `Reconnected to plugin:telegram:telegram` confirms that the server started. From there, send your bot any message in Telegram to get a pairing code for your account.